A team lead deciding how much work her engineers can delegate to an AI model wants to hear from someone who uses one daily. Ben Lafferty, a Staff Engineer on Shopify's Assistants team, tested Claude Opus 4.6 in early access and gave his view in Anthropic's February 9, 2026 article. He said instruction following was "significantly improved" and that this was one of the first early access periods where he hadn't had substantial feedback to give. He called Claude Opus 4.6 "the first model from Anthropic that feels like a true collaborator in my day-to-day work." On delegation, he said, "The time horizon of tasks that I can hand off to the model continues to grow."